A florist's bouquet-card writer has not been deployed to Cloud Run yet, but its developer wants Claude API access prepared in advance. The Google service account exists. What the developer lacks is the long number that identifies it, and there is no running workload from which to decode a token.

Anthropic's Workload Identity Federation needs that number in the federation rule, the set of claims a Google token must match. It is the account's numeric unique ID, carried in tokens as `sub`, and the gcloud CLI prints it:

```bash
gcloud iam service-accounts describe inference-worker@my-project.iam.gserviceaccount.com --format='value(uniqueId)'
```

Substitute the real account address. Put the output into `match.claims.sub` as a quoted string, in full, next to `email`:

```json
"claims": {
  "sub": "104892101234567890123",
  "email": "inference-worker@my-project.iam.gserviceaccount.com"
}
```

Google never reuses the ID, so the rule stays tied to this one account.